`httpx.post` to `https://auth.claude.com/v1/oauth/revoke` unlinks a sign-in connection, the lasting link between an app and a user's Claude account, from Python in the beta for signing in with Claude. The JSON body carries the user's newest refresh token as `token`, along with the app's client ID and client authentication, here a client assertion read from a file.

```python
import os
from pathlib import Path

import httpx

assertion_file = Path(os.environ["CLIENT_ASSERTION_FILE"])

response = httpx.post(
    "https://auth.claude.com/v1/oauth/revoke",
    json={
        "token": os.environ["USER_REFRESH_TOKEN"],
        "client_id": "clid_01ABcDeFgHiJkLmNoPqRsTuV",
        "client_assertion_type": "urn:ietf:params:oauth:client-assertion-type:jwt-bearer",
        "client_assertion": assertion_file.read_text().strip(),
    },
    timeout=10,
)
print(response.json()["revoked_connection_ids"])
```

On success, `revoked_connection_ids` holds the result.